How much judgment a subtask needs should guide which model runs it in a Claude API agent that delegates work to parallel subagents (separate requests that report back to the main agent). Harder subtasks may need a larger model, and parallelism is still expected to shorten the wait, because requests sent together finish when the slowest one does. For plain fact-finding, like reading a claim record to see whether a police report was filed, speed matters most, and the model suited to that job is Haiku 5.5.